Spreading header fields across the page is, in the words of the S&P Global plugin's tear-sheet skill, "the single most important visual signal that distinguishes a professional tear sheet from a default document." To achieve it, a borderless, unshaded table split 50/50 follows the navy full-width banner with its white company name. Market cap, EV (enterprise value), stock price and shares outstanding fill the right cell; ticker, HQ, founded, employees and sector fill the left, each as a bold label plus regular value, such as "**Market Cap** $124.7B". The chosen audience determines the specific fields. The skill is part of Anthropic's anthropics/financial-services repository.